Two costs can be avoided when a Claude request is refused partway through an answer and retried on another model: generating the earlier part of the answer again, and paying a second time for server tools that had completed. Sending the partial response back, at normal input prices, lets the new model produce only the remainder. This is continuing, recommended whenever possible for retries under fallback credit, the Claude Platform beta enabled by `fallback-credit-2026-07-01`.